The `.github/` directory is off limits to fixes in the Sentry autofix quickstart (`managed-agents/sentry-autofix` in anthropics/claude-quickstarts). The host server, which opens pull requests on behalf of the Claude Managed Agents session, refuses any branch that changes anything under that path. The reason is timing: a workflow file added on a pushed branch can run in GitHub Actions before a person has reviewed it.